A wedding-planning chat written in Python runs on Claude Opus 5.6 with a lengthy system prompt of vendors and checklists. Its developer wants that prompt processed when a worker boots, so the first couple gets a quick reply.

A Claude API cache pre-warm does this. The request sets `max_tokens=0`, marks the system prompt with `cache_control` and adds a placeholder message that is never answered:

```python
client.messages.create(
    model="claude-opus-5-6",
    max_tokens=0,
    thinking={"type": "adaptive"},
    output_config={"effort": "high"},
    system=[{
        "type": "text",
        "text": SYSTEM_PROMPT,
        "cache_control": {"type": "ephemeral"},
    }],
    messages=[{"role": "user", "content": "warmup"}],
)
```

The `thinking` and `effort` values are examples and must be replaced with whatever the real chats send. Both are rendered into the prompt, so mismatched settings can write an entry that real traffic never hits. Combining `max_tokens: 0` with `stream: true`, `thinking.type: "enabled"`, `output_config.format`, a `tool_choice` of `{"type":"tool"}` or `{"type":"any"}`, or Message Batches returns `invalid_request_error`.